**Q: Could someone paste a working curl command for checking an environment's work queue stats directly against the Claude API? I just have an API key and my environment ID.**

With the ID in `ENVIRONMENT_ID` and the key in `ANTHROPIC_API_KEY`, run this against `api.anthropic.com`:

```bash
curl https://api.anthropic.com/v1/environments/$ENVIRONMENT_ID/work/stats \
    -H 'anthropic-version: 2026-10-21' \
    -H 'anthropic-beta: managed-agents-2026-04-01' \
    -H "Authorization: Bearer $ANTHROPIC_API_KEY"
```

This calls the Get Queue Statistics endpoint, a GET request in beta, which is why the command carries the `anthropic-beta: managed-agents-2026-04-01` header. The key goes in the `Authorization` header as a bearer token. A successful call returns a JSON object with `type` set to `"work_queue_stats"` along with `depth`, `pending`, `oldest_queued_at` and `workers_polling`.